**Model and harness: who contributes what at Balyasny Asset Management**

A production AI system at the investment firm Balyasny Asset Management (BAM) has two parts, according to Chief AI Officer Charlie Flanagan in an interview Anthropic published on September 17, 2026. One is the model. The other is the harness, the surrounding system that BAM provides. "Both are necessary for a production-quality result," he said.

| Claude Fable 5 contributes | BAM's harness provides |
|---|---|
| Reasoning | Workflow design |
| Synthesis | Approved data and tool access |
| Multi-step problem-solving | Retrieval context |
| | Permissions |
| | Monitoring |
| | Human-review controls |

The two parts also come from different places. The frontier models are Anthropic's, while most of the infrastructure is BAM's own in-house work, including the execution harness, data access and review controls.

BAM has measured the model's side. Flanagan said Claude Fable 5 reached 89.4% on the relevant subset of the firm's evaluation, across thousands of tasks, where the prior production model reached 86.1%. Complex planning, analysis and agentic execution were where it stood out most. In BAMAgent, the firm's internal platform for deploying agents, Fable 5 is the preferred model for planning and analysis. An error in those stages carries into every later deliverable, so BAM assigns its strongest available model to break the problem down, judge which evidence matters and reconcile signals that conflict.

Workflow design and human review appear in a case involving BAM's Chief Economist, who configured an agent workflow for a recurring central-bank analysis. Flanagan said it cuts the job from roughly two days to approximately 30 minutes, while review and judgment stay with the economist.